`data_residency` is an optional body parameter of Create Workspace (`POST /v1/organizations/workspaces`) in the Claude API. When a request leaves it out, the response shows the defaults:

```json
"data_residency": {
  "allowed_inference_geos": "unrestricted",
  "default_inference_geo": "global",
  "workspace_geo": "us"
}
```

Here `"unrestricted"` allows all inference geos, `"global"` is the geo applied when requests omit the parameter, and `"us"` is the region for workspace data storage, which is immutable after creation.